**Brand-new self-hosted Claude Managed Agents server here. Which MCP hosts does it trust out of the box?**

None. The server keeps an allowlist of Model Context Protocol (MCP) hosts, held in the `mcp.allowed_hostnames` setting, and that list begins empty. MCP servers are what give agents tools for working in other systems, and your self-hosted server refuses to connect to any MCP host that the list doesn't name. Until you add an entry, no MCP server is reachable.

To open up a host, put its exact hostname in your settings file and apply the change:

```yaml
mcp:
  allowed_hostnames:
    - mcp.example.com
```

Every additional MCP host needs an entry of its own.